**Worked example: finishing a paused code execution turn (Claude Messages API, Python SDK)**

Suppose an application asks `claude-opus-5-6` to find the 1,000th prime number with the code execution tool. Server tools like this one run in a server-side sampling loop. If that loop uses up its iterations (10 by default), the response has `stop_reason` set to `pause_turn` and the turn is unfinished. This function continues it, up to a fixed number of requests:

```python
client = anthropic.Anthropic()

def handle_server_tool_conversation(client, user_query, tools, max_requests=5):
    messages = [{"role": "user", "content": user_query}]
    container_id = None

    for _ in range(max_requests):
        response = client.messages.create(
            model="claude-opus-5-6",
            max_tokens=4096,
            messages=messages,
            tools=tools,
            container=container_id,
        )
        if response.stop_reason != "pause_turn":
            return response
        messages.append({"role": "assistant", "content": response.content})
        if response.container:
            container_id = response.container.id

    return response

response = handle_server_tool_conversation(
    client,
    "Use the code execution tool to find the 1,000th prime number.",
    [{"type": "code_execution_20250825", "name": "code_execution"}],
)
```

The first request goes out with `container_id` equal to `None`. Assume it pauses. The function appends the content exactly as received and records the ID of the container in which the tools ran. The second request passes that ID, so files written during the first part of the turn remain available. Leaving the ID out would start a fresh container and lose them.

If the second response ends with `end_turn`, it is returned at once. If all five requests pause, the loop exits and hands back the fifth response, still marked `pause_turn`.

In either outcome the return value contains only the last portion of the turn. An application that displays everything Claude did, or that carries the conversation forward, must also retain the paused responses. This loop is for requests without Resumable Messages (beta), which continue paused turns with a token.